**Will this edit interrupt the call center?**

Before editing a connector mid-shift, Omar wants to know whether agents on Claude Desktop on 3P will face restart prompts.

In Claude Desktop 20.24353.0 or later, adding, changing, or removing a remote managed MCP server (an administrator-deployed connector) applies at the app's next configuration check, without restarting. A prompt still appears when:

- The first server is added or the last removed.
- The server is built in, local (`stdio`), runs a helper script, has the `policy-only` transport, or replaces web search or Web Fetch.
- An `ask` or `blocked` tool rule is set or removed, or a server with one is added or removed.
- A server is removed, or its `url` or `name` changes, while `orgPluginSettings` is set or any server has such a rule.
- `toolTimeoutSec` changes, or another setting needing a restart also changes.